An older integration that receives an error on every Claude API request may be naming a model that has been retired. Three models reached that state on July 21, 2025, and all requests to them have failed with an error since then. Those models are Claude Sonnet 3, Claude 2.1, and Claude 2.0.